A CMEK key check, which Anthropic runs on a customer-managed encryption key, adds four access-denied errors to CloudTrail each time it runs. This holds on Claude Platform and Claude Enterprise. The four errors are expected. Because a check happens whenever the key is verified, attached to a workspace, or viewed on claude.ai, each of those actions produces them.